Juicebox is a plugin listed in the Claude marketplace on claude.com. Its listing describes two things that it does inside Claude: it lets users launch sourcing agents, and it gives them candidate and usage insights drawn from Juicebox. Sourcing here means the work of finding candidates. The listing's own one-line summary reads: "Launch sourcing agents and get candidate and usage insights from Juicebox in Claude."